Out of Python habit, Leila labels the new helper in her Claude Code plugin `my_agent`. A colleague reviewing the change says the label won't do, and she asks what is allowed.

The plugin-dev toolkit's agent-development skill sets validation rules for an agent identifier, the value of the `name` field that is used for namespacing and invocation. It must be 3-50 characters long, contain only lowercase letters, numbers and hyphens, and start and end with an alphanumeric character. Underscores, spaces and special characters are excluded.

The skill's examples:

```
✅ Valid: code-reviewer, test-gen, api-analyzer-v2
❌ Invalid: ag (too short), -start (starts with hyphen), my_agent (underscore)
```

Leila's label fails on the underscore. Since her helper reviews code, she renames it `code-reviewer`, which has thirteen characters, uses a hyphen as the separator, and begins and ends with a letter.